Hana has removed every background rule from her bus-timetable widget, yet a solid sheet still sits behind it in Claude. She searches her CSS twice and finds nothing that draws it.

The browser is drawing it. Claude renders an MCP App in an iframe, and browsers give an iframe document an opaque canvas backdrop, white in light mode and near-black in dark mode, when its `color-scheme` differs from that of the embedding page. Hana declares both schemes in the widget's document head:

```html
<meta name="color-scheme" content="light dark" />
```

The tag opts her document into whichever mode the host is in, so the browser drops the backdrop. It also makes the CSS `light-dark()` values in Claude's tokens, the style variables that the host supplies, resolve correctly.